**Why an immediate retry can restart an index build**

Retrying right after a Helm timeout can set back an upgrade of self-hosted Claude Managed Agents on Kubernetes, since another attempt restarts any unfinished index build. Helm timing out doesn't stop the migration, whose Job keeps running. The better order is to read the logs and then inspect the Job with `kubectl -n cma-server get job $server-migrate`, in a terminal where `$server` is set to the server's Deployment name. When the log looks clean, the database's size might be the only reason for the delay. Wait until the Job is done before repeating `helm upgrade`.